A manufacturing engineer notices that one part's list of operations carries no version marking at all. It is the only list on file for that part, so a colleague suggests treating it as the up-to-date one.

That assumption is ruled out by the data-consolidate skill in the Claude for Manufacturing plugin, which joins ERP records, routings and plant exports into one dataset. A routing is the set of operations for a part, and the skill emits a `routings` tab where a routing source exists. When a routing has no revision, the skill tells Claude to treat it as revision unknown. It is never assumed to be the current revision.

The engineer therefore sees the routing described as revision unknown. Downstream skills such as `quote-build` read the consolidated dataset rather than the raw sources, and a wrong join makes them wrong in ways that are hard to debug.